No request flag and no extra handling step is needed to get signed media out of Claude's code execution sandbox on the Claude API. An ordinary Files API download in the Python SDK is enough:

```python
file_metadata = client.files.retrieve_metadata(file_id)
file_content = client.files.download(file_id)
file_content.write_to_file(file_metadata.filename)
```

If `file_id` refers to an image, video, or audio file in a supported format that Claude produced there, the saved copy keeps its visible content as is and carries a signed manifest in its metadata. That manifest is a C2PA Content Credential.